**`RBACRoles.Permissions.List` in the Anthropic Go SDK (beta)**

`client.Beta.Organization.RBACRoles.Permissions.List` is a beta method of the Anthropic Go SDK (anthropic-sdk-go) that lists the permissions of one RBAC (role-based access control) role in an organization. It takes a context, the role ID as a string, and a query of type `anthropic.BetaOrganizationRBACRolePermissionListParams`. The call issues GET /v1/organizations/rbac_roles/{rbac_role_id}/permissions and returns `*pagination.PageCursor[anthropic.BetaRBACRolePermission]` along with an error. The Permissions resource has no other method.

```go
// query is an anthropic.BetaOrganizationRBACRolePermissionListParams
page, err := client.Beta.Organization.RBACRoles.Permissions.List(ctx, rbacRoleID, query)
```